Transcribed family letters go through a genealogy app in batches, each sized to a fixed number of tokens. On Claude Haiku 5.5 fewer letters fit per batch, and some summaries stop short, although the parsing code still works untouched.

The tokenizer, which splits text into tokens, is the cause. Claude Haiku 5.5 uses the same one as Claude 4.7 and later models, and identical text yields approximately 30 percent more tokens than on Claude Haiku 4.5. The exact increase depends on the content. A given token amount therefore holds less text, and a `max_tokens` limit tuned for Claude Haiku 4.5 might cut off equivalent output.

Messages API requests, responses and streaming events keep the same shape, which is why the parser needs no change for this. The developer recounts the letters with `model` set to `claude-haiku-5-5`, then resizes the batches and revisits the output limit.